**Wrapping a native library for .NET, as the Zoom plugin describes it**

Calling native code from .NET raises recurring needs. A wrapper must be structured, native types hidden behind `void*`, native events delivered to managed code via `gcroot`, and resources cleaned up with a destructor and finalizer (`IDisposable`). Strings move between `String^` and `wstring` or `string`, buffers are converted using `pin_ptr` and `Marshal::Copy`, work is dispatched to the UI thread, and images are converted quickly with `LockBits`. These are the 8 C++/CLI wrapper patterns, said to suit any native library, in the guide referenced by the Zoom plugin's `video-sdk/windows` skill in anthropics/knowledge-work-plugins.